**My notes say both the HIPAA and zero data retention statuses for fine-grained tool streaming come with the Covered Models caveat. Correct?**

Only half of that is right. The caveat is attached to zero data retention: that status reads Eligible, with restrictions that apply to Covered Models. The HIPAA status is simply Eligible, with no such qualifier attached to it.

For your notes, fine-grained tool streaming is the Claude Platform feature that delivers a tool's input as Claude generates it, skipping server-side buffering and JSON validation. It is enabled per user-defined tool with `eager_input_streaming` on a streaming request. Both statuses are given for the `/v1/messages` endpoint of the Messages API.